**A one-off typo fix from the terminal**

Someone typed "Enginering" as the label of a permission group, and Sofia, who administers her architecture firm's Claude Enterprise organization, wants it fixed now without writing a program.

A single curl command to the Claude API's beta Update RBAC Group endpoint does it, since that endpoint updates the name of an RBAC (role-based access control) Group. She sets `RBAC_GROUP_ID` to the group's ID and `ANTHROPIC_API_KEY` to her key, then runs:

```bash
curl https://api.anthropic.com/v1/organizations/rbac_groups/$RBAC_GROUP_ID \
    -H 'Content-Type: application/json' \
    -H 'anthropic-version: 2026-10-21' \
    -H "Authorization: Bearer $ANTHROPIC_API_KEY" \
    -d '{
          "name": "Engineering"
        }'
```

A 200 response returns the group object with `name` set to `"Engineering"`. The command works only for Claude Enterprise organizations. It also won't rename a group with source type `"scim"`, because groups provisioned by an identity provider cannot be modified via the API.